Does a negotiated discount let a capped Claude Managed Agents session run longer before pausing? It does not. A $25.00 cap is reached when consumption priced at public list rates adds up to $25.00, even though the discounted customer may be billed less than that. The session budget tracks list cost, a figure separate from the contracted price.